**Retrieve API Key (Admin API)**

Retrieve API Key is an Admin API endpoint in the Claude API that returns information about a single API key in the caller's organization, looked up by its ID.

```
GET /v1/organizations/api_keys/{api_key_id}
```

It requires an Admin API key and is intended for programmatic key management. The key's secret value is never returned. People who want to view or create their own API keys go to the API keys page in the Claude Console.